Faster streaming with extended thinking became available on the Claude API on March 16, 2026, for developers willing to go without the thinking text in the response. A developer should not read the option as a cost control, because Anthropic stated that billing stayed the same when thinking content was left out. The option was the `display` field, switched on with the value `"omitted"` as `thinking.display: "omitted"`.